**Q: I'm new to the customer-support plugin. I assumed a vendor's published documentation would count for more than some chat thread between my teammates. Is that how the customer-research skill ranks them?**

No, the order is the reverse. In the customer-research skill of Anthropic's customer-support plugin, chat belongs to Tier 3 with email and calendar notes, rated Medium because such material is informal and may be out of context or speculative. Third-party docs fall in Tier 4 alongside the web and forums, rated Low-Medium because they may not reflect your specific situation. Below both is Tier 5, which covers inference, analogies and best practices. It is rated Low, and Claude is told to flag anything from it clearly as inference, not fact.